When a specific concern comes up during review of a pull request, any agent can be used to look into it, and once fixes are in, a targeted re-review follows. That is the advice in the README of PR Review Toolkit, a plugin in Anthropic's `claude-plugins-official` repository. After the code passes review, the same README names one agent for improving clarity and maintainability: code-simplifier.